`client.beta().organization().claude_tag().bundles().targets()` in the Anthropic Rust SDK maps four beta methods to the targets of a Claude Tag bundle. On `/v1/organizations/claude_tag/bundles/{bundle_id}/targets`, `create(TargetCreateParams)` sends `POST` and returns `BetaClaudeTagBundleTarget`, and `list(TargetListParams)` sends `GET` and returns `Page<BetaClaudeTagBundleTarget>`. On `/v1/organizations/claude_tag/bundles/{bundle_id}/targets/{target_id}`, `retrieve(TargetRetrieveParams)` sends `GET` and returns `BetaClaudeTagBundleTarget`, while `delete(TargetDeleteParams)` sends `DELETE` and returns `BetaClaudeTagDeletedBundleTarget`.

```rust
// params is a TargetCreateParams
client.beta().organization().claude_tag().bundles().targets().create(params).await
```